**Q: No clue what the right term is here. I want the files from our GitHub project sitting in the agent's workspace when a Claude Managed Agents session starts. Go SDK.**

The term is a session resource. In Claude Managed Agents (beta, under `client.Beta` in Go), you mount a repository by listing it in the `Resources` field of `anthropic.BetaSessionNewParams` when you create the session. That field has type `[]anthropic.BetaSessionNewParamsResourceUnion`, and a GitHub repository is an entry that uses the `OfGitHubRepository` variant:

```go
session, err := client.Beta.Sessions.New(ctx, anthropic.BetaSessionNewParams{
    Agent:         anthropic.BetaSessionNewParamsAgentUnion{OfString: anthropic.String(agent.ID)},
    EnvironmentID: environment.ID,
    Resources: []anthropic.BetaSessionNewParamsResourceUnion{{
        OfGitHubRepository: &anthropic.BetaManagedAgentsGitHubRepositoryResourceParams{
            URL:                "https://github.com/org/billing",
            MountPath:          anthropic.String("/workspace/billing"),
            AuthorizationToken: "ghp_your_github_token",
        },
    }},
})
if err != nil {
    panic(err)
}
```

The agent and the environment have to exist before this call, since the session refers to both by ID.